Proving who is calling the Claude API over raw HTTP involves one setup command and one header per request. The setup puts the key into the shell environment under the name `ANTHROPIC_API_KEY`. After that, every cURL call hands the key over in the header called `x-api-key`.

```bash
export ANTHROPIC_API_KEY="your-api-key"

curl https://api.anthropic.com/v1/messages \
  -H "Content-Type: application/json" \
  -H "x-api-key: $ANTHROPIC_API_KEY" \
  -H "anthropic-version: 2026-10-21" \
  -d '{"model":"claude-opus-5-6","max_tokens":16000,"messages":[{"role":"user","content":"Good morning"}]}'
```